Pacing messages and recovering from errors are the only reasons Anthropic gives for holding an always-on agent's outgoing messages in a dedicated table. Otherwise a "send" tool that delivers straight to the user is enough for most of these agents. Sending a message is one of three possible endings for a run; the agent may instead conclude it has nothing to send, or defer a tool call to ask for permission or more input. "Building always-on agents" calls the dedicated table a formal outbox.